**Who decides when synthesis begins**

Remaining gaps do not block progress if the user chooses to continue at the checkpoint; that answer is decisive, and `waypoints/progress.json` then gets `current_phase="synthesis"` along with a record of the gaps. For an unattended run, the phase remains `"research"` only as long as the budget allows and either threat Level 1 coverage is below 100% or Level 2 coverage is below 90%. Both rules govern the exit from the Research phase in Anthropic's asset-comps skill, part of the anthropics/life-sciences repository.